Filtering on one part of a website, such as everything under `example.com/blog` including `example.com/blog/post-1`, is possible for Claude API web search but not for web fetch. The fetch tool matches by domain alone, which means a filter entry carrying a path has no fetch URL it can ever match. Developers should therefore reserve subpath entries for the `allowed_domains` or `blocked_domains` list of the web search tool.